**`display_name` and `description` in `/v1/models`**

`display_name` and `description` are optional fields that Claude Desktop on third-party (3P) reads on each model object in an LLM gateway's `/v1/models` response. The first, `display_name`, sets the label in the model picker when the app can't derive a label from the model ID. The second, `description`, adds a one-line description beneath that label. Both are ignored when the app skips the `/v1/models` call because every `inferenceModels` entry is a full model ID.